The main Zoom MCP server, when probed for the Zoom plugin's tool reference, did not expose several older tool names that had been inferred rather than confirmed. The reference gives these as examples:

```
list_meetings
get_meeting
create_meeting
get_user_profile
list_available_tools
get_tool_details
```

The finding describes what that probe observed. For the current list, the reference points to the live response of the MCP `tools/list` call.